**`/chat/users/{userId}/messages/{messageId}` in the Zoom Team Chat API**

This path addresses a single chat message in the Zoom Team Chat API and accepts three methods. GET retrieves the message, PUT updates it and DELETE deletes it. The operation IDs below come from the `team-chat.md` reference of the Zoom plugin in anthropics/knowledge-work-plugins, which is generated from Zoom's official API Hub `paths` object and gives the base URL as `https://api.zoom.us/v2`.

```
GET    /chat/users/{userId}/messages/{messageId}  getChatMessage
PUT    /chat/users/{userId}/messages/{messageId}  editMessage
DELETE /chat/users/{userId}/messages/{messageId}  deleteChatMessage
```